**What arguments does the Anthropic Python SDK want when I register an endpoint to receive Claude API traces, and what comes back?**

That endpoint is a telemetry destination, created with `client.organization.telemetry_destinations.create`. Pass the OTLP endpoint's base URL, the headers that authenticate to it, the trace settings and the workspace coverage. The returned object has an `id`.

```python
import anthropic

client = anthropic.Anthropic()

destination = client.organization.telemetry_destinations.create(
    endpoint_url="https://gateway.example.com/otlp",
    headers={"authorization": "Bearer YOUR_OBSERVABILITY_API_KEY"},
    traces={"content_mode": "metadata_only"},
    workspaces={"type": "all"},
)

print(destination.id)
```

This is an Admin API call, so it needs admin credentials. On the Claude API, that means an admin CLI sign-in or an `org:admin` token for a service account with the admin role. Once traces are delivered, the service that you chose holds them, outside Anthropic, under its own retention and access controls.